A startup founder needs three agent jobs running at once and is also weighing a second server. In the OpenShell demo from `anthropics/claude-quickstarts`, which runs Claude Managed Agents sessions in NVIDIA OpenShell sandboxes, one poller serves one session at a time. She gets concurrency by running `./start.sh` in as many terminals as she wants concurrent sessions, so three terminals for three jobs. The self-hosted environment is a queue and spreads sessions across them. Adding more hosts works too, with one catch. A sandbox lives on one host's gateway, the local OpenShell service that creates sandboxes. If a different host claims a follow-up message for a session, that work starts with an empty `/workspace`, without the files written on the first host.